# Migration note: replacing an Admin API key that holds `read:org_audit`

This note covers an Admin API key, a credential for managing and reporting on Claude organizations, that has the `read:org_audit` scope and is being replaced by a key created under Centralized Management. A scope is a permission selected when a key is created.

**Scopes for the new key.** Select these four in place of `read:org_audit`:

```
read:compliance_activities
read:compliance_user_data
read:compliance_org_data
read:rbac_groups
```

**What needs additional keys.** A program that reads members, invites, or custom roles also needs a `read:members` key, created separately in each organization. A parent with three organizations ends up with one parent-level key plus three `read:members` keys.

**Where the parent-level key comes from.** Keys that work across all organizations under a parent organization are created and deleted at https://admin.claude.com/api-keys, under **Identity and access**. A key with Compliance API scopes requires the parent organization owner role.

**Eligibility.**

| Parent organization | How to replace a key that reads other organizations |
| --- | --- |
| Enrolled in Centralized Management and includes a Claude Enterprise organization | Create the key on admin.claude.com |
| Anything else | Create a key in each organization |

**Why claude.ai can't supply a like-for-like copy.** An existing key from claude.ai or the Claude Console that works across all organizations continues to do so. That reach stays with the existing key. Any key you create in claude.ai is limited to your own organization, so a cross-organization replacement follows one of the two rows above.

Switch the program to the new keys and check that its calls succeed before deleting the old key.